The `tres-wallets-upload` skill in the TRES Finance plugin for Claude Code gives Claude three responses after the on-chain preview. If any row has an error, the user is told to correct the data and re-paste it before going further. If the only issues are warnings for wallets already in Tres, Claude asks: "Ready to upload? Existing wallets will be updated. Type **yes** to confirm." If every row is valid, it asks: "Ready to upload N wallets to Tres Finance. Type **yes** to confirm."